**The Data retention page shows two storage settings for EFS. Do I need two separate buckets?**

No, one Cloud Storage bucket can serve both. In the Claude Console, Enterprise Frontier Safeguards (EFS, beta) has **Sealed Safety Data storage** for the workspace's Sealed Safety Data and **Safety Case and Transcript storage** for Transcripts and Safety Cases. Transcripts and Safety Cases aren't sealed, so your team can read them. When the page shows the second setting, you can select the same bucket there.

Claude Models on Google Cloud (Anthropic managed) adds two conditions. The save fails if no bucket is selected under **Safety Case and Transcript storage**. If the page doesn't show that setting at all, contact your Anthropic account team before you save.